Yearbook season is approaching, and a school-photo company wants everything on the newest models: speedier replies for its live editor, enormous single outputs from overnight bulk jobs, and a screen-clicking agent on Amazon Bedrock that operates layout software.

Each item runs into something missing on Claude Opus 5.6 and Claude Sonnet 5.6:

- **Fast mode** is not offered on either model unless Anthropic's docs list it, so check there before planning around it.
- **300K batch output** is absent. Both models have 128K max output, so split the overnight jobs into smaller pieces.
- **The `computer_20251124` computer use tool** is unavailable, even on Amazon Bedrock.

The Bedrock agent cannot keep that tool version on either model. The later toolset, `computer_toolset_20260801`, is the one that computer use on Claude Opus 5.5 already needs.